**Q: What are the steps for handing Claude Tag an ongoing responsibility?**

A: There are four:

1. **Give the work a channel.** Create or pick one where the work will live. You and Claude both post there.
2. **Connect what Claude needs to read**, such as the tracker, the channels where the work happens and the docs where decisions land. Ask `what can you access from here?` to confirm.
3. **Tell Claude the goal, what it owns, and which decisions to check with you on.** The goal is one measurable outcome that a person sets.
4. **Correct Claude as it goes.** When it surfaces something useful or misses something, say so in the thread and save the pattern.